Reading queue statistics or stopping a work item in a self-hosted Claude Managed Agents environment counts as a control-plane operation. Such a request carries `x-api-key` and the beta header `managed-agents-2026-04-01`, and it should originate somewhere other than the worker host. The reason for that placement is that the agent's tools execute on the worker's infrastructure, and an organization-scoped API key set there would be exposed to them. The one credential that won't work for `stats` or `stop` is the worker's own, the environment key stored in `ANTHROPIC_ENVIRONMENT_KEY`.